Once a user has switched off the public link for a Claude chat (a Free, Pro, Max, and Ultra feature), a search listing can remain until the search engine recrawls the page, which can take some time. A copy saved on a third-party site is a separate matter, handled by contacting that site directly. For the listing in Google search results, the wait can be shortened with Google's Remove outdated content tool.